**Q: Does the Snapchat Ads – Automations.app plugin only handle creative and targeting, with nothing for product feeds?**

It handles feeds too. The Snapchat Ads – Automations.app plugin, found in the Claude marketplace on claude.com, includes a skill named snapchat-ads-commerce-catalog. Per the listing, this skill reviews three things for Snapchat Ads commerce: the health of the commerce feed, concepts for Collection Ads, and results at the product level. A merchant running Snapchat Ads could use it to look over feed health and see how individual products performed, or to get a review of Collection Ads ideas.